**If one question fails in the Ruby MCP chatbot, do I have to restart it? And how do I get out?**

No restart is needed. The `chat_loop` method in the Ruby client from the Model Context Protocol (MCP) "Build an MCP client" tutorial (docs version 2026-07-28) rescues errors per query, prints the message and prompts again. It is a command-line loop that prints "Query: " and reads a line with `$stdin.gets`. To leave, type `quit` in any letter case, or end the input. Empty queries are skipped.

```ruby
loop do
  print "\nQuery: "
  line = $stdin.gets
  break if line.nil?

  query = line.chomp.strip
  break if query.downcase == "quit"
  next if query.empty?

  begin
    response = process_query(query)
    puts "\n#{response}"
  rescue => e
    puts "\nError: #{e.message}"
  end
end
```